Before answering Anthropic about one specific case, Oluwaseun, who runs the platform team at an online tutoring business, wants to reread everything Anthropic has said about it. He has been scrolling through the full list and searching for the case number.

The optional `case_id` query parameter does that search for him. On `GET /v1/compliance/review/notices`, the List Review Notices endpoint of the Claude API's beta Compliance API, it returns only notices whose `case_ids` include the given case, an ID of the form `rvc_...`:

```bash
curl -G https://api.anthropic.com/v1/compliance/review/notices \
    --data-urlencode "case_id=$CASE_ID" \
    -H 'anthropic-version: 2026-10-21' \
    -H "Authorization: Bearer $ANTHROPIC_API_KEY"
```

An empty result needs care. A case that the API key can't read returns an empty list, so an empty `data` array does not prove that no notices exist for the case.